**What are the usual ways to mix agent architectures? Quick list, please.**

Three common hybrid patterns are named in Anthropic's Building Effective AI Agents guide, a hybrid being an architecture that combines more than one pattern:

1. Hierarchical systems with parallel processing, where a supervisor agent delegates to specialist agents that coordinate parallel workflows.
2. Sequential workflows with dynamic routing, where a linear process invokes different agent types based on intermediate results.
3. Single agents with multi-agent escalation, where simple agents handle routine tasks and automatically trigger a multi-agent system on edge cases.

The guide presents these three as common combinations that production systems can evolve into.